**`Claude's last turn` and `the watch had no next check-in set`**

`Claude's last turn` and `the watch had no next check-in set` are reasons in Claude Code's `Stopped watching` line. Both mean that Claude didn't set a next check-in during its last turn of a watch, its ongoing pull request work after `/ship` or `/steward`. The turn may have ended in an error, or you may have declined a permission prompt. If the line says `Fix that first`, fix the error above it. Then type the command that the line gives. Before v2.1.339 the line says `the watch stalled`, and before v2.1.331, `no next check-in was set`.